**Runbook: adding a new platform target for Claude Sonnet 5.5**

Follow these steps when a service that calls Claude Sonnet 5.5 is deployed against an additional platform.

**Step 1: select the model ID.** Two of the seven platforms need a prefixed ID, and both are Amazon Bedrock variants.

```
Amazon Bedrock                    anthropic.claude-sonnet-5-5
Amazon Bedrock (bedrock-runtime)  global.anthropic.claude-sonnet-5-5
All five others                   claude-sonnet-5-5
```

The five that take the plain ID are the Claude API, Microsoft Foundry, Claude Platform on AWS, Claude Models on Google Cloud (Google managed) and Claude Models on Google Cloud (Anthropic managed). Claude Platform on AWS is the easy one to get wrong, since it has AWS in its name yet uses no prefix.

**Step 2: strip sampling parameters.** Search the request template for `temperature`, `top_p` and `top_k`. Any one of them makes Claude Sonnet 5.5 reject the request with a 400 error, so delete them.

**Step 3: decide on thinking.** Doing nothing leaves adaptive thinking on, meaning Claude Sonnet 5.5 decides how much to think under the guidance of the effort parameter. A service that needs no up-front thinking sends the lowest setting, `thinking: {type: "between_tools"}`, with effort at `high` or below. Remove any thinking type of `"disabled"`, which also produces a 400.

**Step 4: send a test request.** If a 400 comes back, recheck steps 2 and 3, including values that a shared wrapper may add to the request.